A dashboard that tracks `usage` numbers will show a jump when traffic shifts from Claude Haiku 4.5 to Claude Haiku 5.5, even if the prompts are identical. Token counting results rise as well. Expect about 30 percent more tokens, though the figure varies with content. Requests, responses and streaming events keep their shape, so the difference is in the counts. The cause is Claude Haiku 5.5's tokenizer, which it has in common with Claude 4.7 and later models.